After reading a long memo on a cloud storage subscription, a deputy general counsel wants to see her options laid out, with the choice left to her. The saas-msa-review skill in the commercial-legal plugin of Anthropic's claude-for-legal repository tells Claude to end its review with a next-steps decision tree, as set out in the `## Outputs` section of CLAUDE.md. The tree has five default branches: draft the X, escalate, get more facts, watch and wait, and something else. The skill calls these "a starting point, not a lock-in," and Claude is to customize the options to what the review just produced. It states the division of work this way: "The tree is the output; the lawyer picks."